**The field to ignore when checking a customer's EFS standing**

Checking where a customer stands in Enterprise Frontier Safeguards (EFS) on Claude Platform involves a single program field of the user profile, `programs.efs` (`Programs.Efs` in C# and Go). A neighboring field describes Enterprise Data Controls, something that platforms are unable to offer to their own customers, so it says nothing useful to a platform offering EFS. That inapplicable field is `programs.edc`.